**Can I use bullet lists and bold text in hillclimb transcript messages, and can the assistant's reasoning be tucked away so it doesn't swamp the page?**

Yes to both. In the hillclimb state schema (v2), `Turn.content` is markdown for `system`, `user` and `assistant` turns. The assistant's extended thinking has a separate optional string field, `thinking`, and the report makes it collapsible:

```json
{
  "role": "assistant",
  "content": "**Answer:** 42",
  "thinking": "Multiply 6 by 7."
}
```

The markdown rule does not extend to tool turns. For the `tool_call` and `tool_result` roles, `content` holds pretty-printed arguments or results instead.